**Everyone on our team runs Research inside projects, so can we allocate 100% of the bill to departments?**

Probably not, because some cost is reported under no project. In Usage and Cost Analytics API reports by project and project tag (beta, for Claude Enterprise organizations with access to project tags), part of each claude.ai Research run's cost is listed without a project. The same is true of most usage from before reporting by project became available to your organization.

That cost appears in rows where the project is `null`. Those two cases are examples rather than a complete list. Before you start charging costs back to departments, decide how you'll handle the amount that has no project, for instance by assigning it to a shared budget.